`properties.page` is where each document section in the `docx` JavaScript library holds its page setup. The `docx-js.md` tutorial in the resume-generator demo of anthropics/claude-agent-sdk-demos shows three keys. `margin` is measured in DXA, twentieths of a point, with 1440 equal to 1 inch. `size` sets the orientation. `pageNumbers` sets the starting number and a `formatType`, which besides "decimal" can be "upperRoman", "lowerRoman", "upperLetter" or "lowerLetter".

```javascript
properties: {
  page: {
    margin: { top: 1440, right: 1440, bottom: 1440, left: 1440 },
    size: { orientation: PageOrientation.LANDSCAPE },
    pageNumbers: { start: 1, formatType: "decimal" }
  }
}
```